# Briefing: what the ip-legal setup records and why it matters

**Subject.** The cold-start-interview skill configures `ip-legal`, the intellectual property plugin in Anthropic's GitHub repository `anthropics/claude-for-legal`.

**What the plugin keeps.** The orientation that Claude gives during the interview lists three kinds of record. The first is the practice profile, which includes the brand watch list, the approval chain and the triggers for cease-and-desist (C&D) letters. The second is a portfolio register showing renewal deadlines. The third is a set of per-matter clearance and triage memos. What the plugin learns about practice-area mix, jurisdiction footprint, enforcement posture and approvers is written to a plain-text file, and every skill in the plugin reads from that file. Users are told that everything they answer can be changed later.

**What is stored outside the plugin.** Company-level facts belong in a profile shared among the legal plugins, `~/.claude/plugins/config/claude-for-legal/company-profile.md`. These are the company name, practice setting, industry, what the company sells, its size, jurisdictions, regulators, risk appetite and escalation names. The skill says they should not be re-asked if that profile exists. Playbook positions, review framework, house style and supervision model are plugin-specific and are not moved into the shared file.

**Why the answers affect results.** The skill supplies reasoning for Claude to offer when a user pushes back on the time cost. Each command in `ip-legal` depends on the configuration produced by the interview. A generic configuration yields a generic enforcement posture, a generic approval chain and a generic clearance threshold. According to the skill, describing how the practice actually operates, including its real approval chain, its real "when we send a C&D" trigger and its real brand watch list, separates "a legal AI tool" from "a tool that works the way you work."